Anthropic's article "COBOL Modernization with AI: Breaking the Cost Barrier" reports that the pool of people who understand COBOL gets smaller every year. It gives three reasons. The developers who built these systems retired years ago, and their institutional knowledge left along with them. Production code has been changed again and again over decades while its documentation fell behind. Few replacements are being trained, since only a handful of universities teach the language.